**Clicking around the Claude Console and I can't find where GitHub Actions gets connected. Any pointers?**

Open the Workload identity page at `platform.claude.com/keys/workload-identity`, click **Connect workload**, and pick the **GitHub Actions** tile. That starts a wizard for Workload Identity Federation (WIF), the feature that lets a workflow trade GitHub's identity token for a short-lived Anthropic access token.

The wizard creates three resources for you: a federation issuer (GitHub's token issuer, registered with Anthropic), a service account (the rule's target), and a federation rule (which decides which workflow runs can authenticate). Check your access first, since whoever runs the setup needs permission to create service accounts, federation issuers and federation rules in the Anthropic organization.